**Scheduling Claude Managed Agents work when building on AWS**

A developer who builds with Claude Managed Agents through Claude Platform on AWS may ask whether the scheduling feature is offered on that platform. The answer has been yes since October 14, 2026. The feature to look for is called scheduled deployments, and that date is when Anthropic extended its availability to Claude Platform on AWS.